Missing video frames in a Linux app on the Zoom Video SDK come from not subscribing to the user's video pipe, according to the troubleshooting guide in the Zoom plugin for Claude. One place to subscribe is `onUserVideoStatusChanged`: loop through the users, fetch each one's pipe, and subscribe at 720p.

```cpp
IZoomVideoSDKRawDataPipe* pipe = user->GetVideoPipe();
pipe->subscribe(ZoomVideoSDKResolution_720P, videoDelegate);
```

Since Linux offers no Canvas API, this mechanism, the Raw Data Pipe, is the route video has to take.